**Q: I'm new to managing Claude Desktop on third-party (3P) and not confident with JSON. How can I turn off web fetch just for Code?**

The in-app configuration window can do it. Under **Disabled built-in tools**, the row for `WebSearch` or `WebFetch` has a menu with **Everywhere**, **Claude only**, and **Code only**. Pick **Code only** on the `WebFetch` row to remove Web Fetch from Code sessions and keep it in the Claude tab.

The window also adds `mcp__none__none`, a placeholder name that matches no tool, where the `disabledBuiltinTools` list needs it. Per-part removal requires Claude Desktop 19.9903.0 or later, and for `WebFetch` it changes nothing while you route Web Fetch through your own MCP server.